**A 403 where a 404 was expected when deleting a Code Artifact**

If the server is unable to delete in every organization that an API key reaches, a Code Artifact delete that would otherwise end in 404 ends in 403. A 404 would normally be the answer for a nonexistent Artifact, another parent organization's Artifact, or a repeated delete. In the Claude Compliance API's Delete Code Artifact endpoint (`DELETE /v1/compliance/apps/code/artifacts/{artifact_id}`), this 403 carries the error code `deletion_not_allowed`.